"Use an existing folder" is an option for creating a classic project in Claude Cowork. It takes a folder on the user's computer and makes it the context for the new Cowork project, a workspace for related tasks. After selecting the folder, the user can name the project, choose where to save it on the computer, add instructions, and attach any additional files. Clicking "Create" finishes the setup, and the project is ready to use.